A patient advocate wants to know when the outcomes of a trial her members joined will be visible on the public registry, and what she will find there.

Anthropic's clinical-trial-protocol skill (anthropics/healthcare repository) covers this in the publication and data sharing section of the protocols it drafts. Results are posted to ClinicalTrials.gov per 42 CFR Part 11 of the Code of Federal Regulations, if applicable, within 1 year of the primary completion date. The posting includes participant flow, baseline characteristics, primary and secondary outcome measures, and adverse events.

Two details shape her expectations. The one-year period counts from the primary completion date. The commitment also carries the condition "if applicable," so she would first need to know whether 42 CFR Part 11 applies to this particular trial.